**Q: A lawyer friend told me app store privacy labels can get you in trouble with the FTC even though you fill them in yourself. Does Anthropic's policy-monitor skill take the same view?**

Yes. The privacy-legal policy-monitor skill in anthropics/claude-for-legal states that Apple App Privacy (the "nutrition label") and Google Data Safety labels are self-declared and FTC-enforceable. In its view, a company that updates its privacy policy without updating its App Store label has a material, regulator-visible inconsistency.

The skill calls for two checks. One is when the label was last updated. The other is whether the label matches the current policy's data categories, purposes and sharing.